A game studio's level-testing tool has a "cancel and discard" button. It works on finished jobs, but it can't remove a job while the agent is still playing through a level.

In Claude Managed Agents (beta), a session whose status is `running`, meaning the agent is actively executing, can't be deleted or archived. The button needs three steps:

1. Send a `user.interrupt` event by itself.
2. Wait until the session is `idle`, the status in which the agent waits for input.
3. Delete or archive the session.

The Python SDK shows the status through a retrieve call:

```python
retrieved = client.beta.sessions.retrieve(session.id)
if retrieved.status == "idle":
    client.beta.sessions.delete(session.id)
```

If the session has an open workflow run, an interrupt doesn't end that run, and the call might return a 400 error even at `idle`. Have the agent stop its runs first, or wait for them to end.